One team may work in Figma, another in Sketch, and a third in some other design tool with an MCP server (the connector that links a tool to a plugin). To refer to all of them with one piece of text, the design plugin in Anthropic's knowledge-work-plugins repository writes `~~design tool`, which means whichever design tool the user has connected. The same convention covers every kind of tool the plugin mentions: two tildes followed by a category name, a form that the plugin's CONNECTORS.md writes generically as `~~category`.